Hashes and token-count estimates, held for a limited time: that is the full content of the fingerprint the Claude API keeps in order to compare one request with the next. Raw prompt text is never part of it, and neither prompts nor Claude's outputs are stored. The fingerprint stays scoped to your organization and workspace and is not used for anything besides the comparison. The zero data retention (ZDR) eligibility of this feature, cache diagnostics, is listed as qualified, with restrictions for Covered Models.